**I tried updating a TRES setting and got an invalid enum value error. How do I find out which values it will accept?**

Use introspection on the enum type. The tres-settings-management skill in the TRES Finance plugin for Claude Code says that an invalid enum value error in the TRES MCP GraphQL API means a wrong value was given for a setting. An enum is a type limited to a fixed set of named values. The skill's resolution is to call `introspect`, the MCP tool for discovering fields and types, on that enum type to show the valid options.